At a dog grooming salon, the booking agent can move appointments through a tool the developer wrote. The owner wants to approve each move, so the developer plans a single reply that means both "yes, go ahead" and "here is the new time."

Claude Managed Agents (beta, header `managed-agents-2026-04-01`) separates those two answers. An `agent.custom_tool_use` event signals that the agent called one of your custom tools. If the call is allowed, your application responds with a `user.custom_tool_result` event, which here would report the rescheduled slot.

The owner's yes or no belongs in `user.tool_confirmation`. That event approves or denies a tool call when a permission policy requires confirmation. It isn't limited to custom tools: it also covers calls to the prebuilt agent tools and to MCP server tools.